A classroom aide handing out three versions of a worksheet wonders whether the advanced group also gets word help, and whether any notes meant for adults are printed on the pages. The `k12-lesson-differentiation` skill in anthropics/k12-teacher-skills settles both questions for its ELA student materials, identified as `worksheet_group_a`, `worksheet_group_b` and `worksheet_group_c`. None of them contains teacher notes, look-fors or rationale. All three include a vocabulary glossary, sentence frames, the "If you finish early" anchor task and an open-ended reflective prompt. The skill ties this to rubric item O5, which calls for UDL supports across all tiers rather than for the Below group alone. These four elements are pulled from `shared`, the common block of content, so they are identical across tiers by construction. One of the sentence frames is "My claim is ______. One reason is ______."